**Q: As an admin, I used to get a bare "Connection error" from Claude Code and no hint when our managed settings were malformed. Is troubleshooting any better now?**

Both problems were addressed in Claude Code 2.1.33, released February 6, 2026. From that version, errors from invalid managed settings were surfaced, so a bad managed configuration produced an error you could see. The release also improved the messages for API connection failures. In place of the generic "Connection error", Claude Code showed the specific cause, such as ECONNREFUSED or an SSL error. If a user's machine only ever reports the generic message, ask them to run `claude --version` and check whether their installation predates 2.1.33.